Anthropic's article "Turning conversation into knowledge: how Slack builds human-agent teams" draws on a conversation with Jaime DeLanghe, Slack's Chief Product Officer. Among its recommendations on measurement, it says to treat AI usage metrics as a pulse check, not as proof of value. Its reasoning is that activity tells an organization that adoption is happening but does not tell it that the adoption is working. Token usage is one such metric: the article says it shows that the lights are on, which is important to know but not sufficient.